**The `[1m]` suffix and the 1M context error**

The `[1m]` suffix marks a model variant in Claude Code that uses the 1M-token extended context window. If you explicitly selected a `[1m]` model and see `Usage credits required for 1M context`, run `/model` and choose a model without the suffix to clear the error. Should the error persist after that, a 1M model ID may be set in another configuration location, so check the other places where the model can be set, in priority order.